January 2027 is when one deprecated Claude Code capability starts to turn off. Microsoft Foundry, Amazon Bedrock, and Google Cloud (Google managed) do not offer it. Users on Google Cloud (Anthropic managed) or Claude Platform on AWS need Claude Code v2.1.300 or newer for it, and Anthropic Console and Claude subscription users also have access. That capability is Advisor.